**Q: I've always thought of tech debt as messy code, but a teammate says the Engineering plugin's tech-debt skill splits it into several kinds. What are they?**

Messy code is only one of six kinds. The tech-debt skill, part of the Engineering plugin in Anthropic's knowledge-work-plugins repository, sorts technical debt into these categories:

1. Code debt
2. Architecture debt
3. Test debt
4. Dependency debt
5. Documentation debt
6. Infrastructure debt

Each category comes with examples of what belongs in it and with an associated risk. Flaky tests, for instance, are an example of test debt, whose risk is that regressions ship. Manual deploys are an example of infrastructure debt, whose risk is incidents and slow recovery.